A real estate listings company runs its agent through Claude Models on Google Cloud (Anthropic managed) and wants the agent to call an in-house price estimator from the company's own sandbox. The developer went looking for an environment key to give the sandbox program, since the examples she had seen used one.

On Claude Models on Google Cloud (Anthropic managed), the self-hosted sandbox setup for Claude Managed Agents (beta) is different. She writes her own worker, and it uses Google Cloud credentials in place of the environment key. The estimator is a custom tool, a tool her own code runs, so when the agent emits `agent.custom_tool_use`, her worker sends the estimator's output as a matching `user.custom_tool_result` event. It does this for each custom tool's result. A worker written by hand should also act on each custom tool call's permission outcome.